Several agents issuing shell commands on your machine at the same moment is normal behavior for Claude's Python orchestration mode example. None of the commands is sandboxed, and all of them are written by the model, so the exposure comes from many agents at once and not from a single loop. Pick the starting directory and the environment with that in mind, and use only ones you accept opening up. The stage that creates this parallel activity is the fan-out, triggered when the lead agent calls the Workflow tool.